Porting a garden-center stock assistant to Ruby, a developer translates the old code line by line and types the method for sending exactly as English spells it, `send(`. A colleague points out that Ruby already has a built-in method with that name.

The Anthropic Ruby SDK stays clear of the clash. It names its send method `send_(`, with a trailing underscore, so that it does not shadow `Kernel#send`. Ruby code for Claude Managed Agents uses the `send_(` form throughout, so the translated lines need the underscore added. The system prompt parameter follows the same convention: it is `system_:`, which avoids shadowing `Kernel#system`.

Line-by-line porting carries a wider risk, since Ruby names should not be extrapolated from cURL shapes or from another language's SDK. For any class, method or field that is unclear, the developer checks the Ruby SDK repository or the relevant docs page.